"Beyond permission prompts: making Claude Code more secure and autonomous" is an article that Anthropic published on October 8, 2025. It introduced two features for Claude Code, the tool in which Claude writes, tests and debugs code alongside a developer: a sandboxed bash tool and Claude Code on the web. Both are built on sandboxing, which means setting boundaries within which Claude can work freely. Anthropic designed them to give developers a more secure place to work while allowing Claude to run more autonomously and with fewer permission prompts.